The MCP Tasks and Events Working Group (WG) got its name on 2026-10-16, when the Triggers and Events WG was renamed. The same change moved the Tasks scope and its leads to this group from the Agents WG. Tasks is the Model Context Protocol's foundation for durable asynchronous execution, identified as the `io.modelcontextprotocol/tasks` extension, and stabilizing it is part of the renamed group's scope.